Who browsed the file list, or who looked up a file's metadata? For the Claude Files API, that question has no answer in the Compliance API's Activity Feed, because neither action is logged there. A second kind of absence comes from timing. If a file was uploaded, downloaded or deleted during a stretch when the organization's Compliance API was off, no entry exists for it, and enabling the Compliance API later does not fill in the history. Switch it on first, then treat the Activity Feed as your record.